Tunde is a data analyst who wants to move into building AI features. He writes Python scripts every day and has read the occasional JSON file, but he has never called Claude from code. Before he signs up for training, he wants to know whether he is ready.

The Claude Academy course "Building with the Claude API" lists three prerequisites:

- proficiency in Python programming
- basic knowledge of handling JSON data
- access to an Anthropic API key

The bar differs by item. Python calls for proficiency, while JSON needs only basic knowledge. Tunde's daily scripting and light JSON experience cover the first two, so what remains is getting access to an Anthropic API key before he begins. He should also note that the course is marked as retiring soon.